`--json` is a `claude plugin install` flag in Claude Code intended for use in scripts. It replaces the human-readable message with one JSON object, printed on the last line of stdout. Parse only that line, because Claude Code prints any command the marketplace declares ahead of it.

```bash
claude plugin install formatter@my-marketplace --json
```